`Anthropic`, `Anthropic.Helpers` and `Anthropic.Models.Messages` are the three namespaces imported by Claude API C# SDK streaming code that uses `MessageContentAggregator`, the class that collects events and builds the final `Message`. Their `using` directives go at the top of the file, ahead of the request parameters and the `await foreach` loop.

```csharp
using Anthropic;
using Anthropic.Helpers;
using Anthropic.Models.Messages;

var aggregator = new MessageContentAggregator();
```